Chat and Cowork unified, the Enterprise reporting label for the new unified Claude experience, begins collecting a member's data on the day that member first gets access. Usage from before that day isn't relabeled and remains under Chat or Cowork. If the organization later turns the new unified Claude experience off, usage recorded while it was on keeps the Chat and Cowork unified label, and new usage is reported under Chat and Cowork again.